Saved entries let a custom Claude artifact, an interactive page like a tracker or intake form, keep what people enter into it. To set this up, a person tells Claude what the artifact should keep. The entries are still there the next time anyone opens the artifact, and they remain even after Claude changes it. Saving entries needs a paid plan. Each artifact also has a storage limit, which the Help Center lists.